**Dumb question maybe: in a 40-turn agent job on the Claude API, is my very first message billed once?**

No, it is transmitted 40 times. The growing history is resent on every turn of an agentic task, so the opening turn rides along in request 1, request 2 and every request through number 40. The system prompt and tool definitions repeat in the same way.

Prompt caching is what makes this repetition cheaper. It leaves the 40 transmissions in place and reprices them: once content is cached, later requests pay for it at the model's cache-read rate, which is a small fraction of the base input price. That fraction differs by model, so look it up on the Pricing page for the model you run.